**Which hook pattern suits adjustable rules**

Users may want to configure how a Claude Code hook behaves, a project may need its own settings, a team may have its own rules, and validation criteria may need to be dynamic. The plugin-dev toolkit's hook-development reference, kept in Anthropic's claude-plugins-official GitHub repository, addresses these four needs with one approach: the hook script reads a JSON configuration file and acts on the values there. Its illustration is a size check governed by the keys `strictMode` and `maxFileSize`. The approach is Pattern 10, Configuration-Driven Hooks.